**Q: I never touch my history, but I use the MCP connector with Claude Opus 5.6. Could a conversation still break partway through?**

It could. Claude Opus 5.6 applies a prefix check whenever a Messages API request includes an earlier `thinking` block: the `system` prompt, `tools`, and messages before the block must not have changed. If you use the MCP connector without a pinned tool list, a change to a server's tools can fail that check, even though your own code edited nothing. By default, the failure appears as a "bound to a different conversation" 400 error.

The safeguard is to pin your MCP tool lists, which is a beta feature. Include it in your preparation when migrating to Claude Opus 5.6.